A platform team runs a review pipeline for mobile app releases: Claude Opus 4.8 finds issues, then later stages verify them, merge duplicates and rank them. Real bugs still go missing, because the first prompt also asks the model to report only what it is sure of.

Taking confidence filtering out of the finding step often helps. When a harness has its own verification, deduplication or ranking stage, the prompt should state outright that the job at the finding stage is coverage, not filtering:

```text
Report every issue you find, including ones you are uncertain about or consider low-severity. Do not filter for importance or confidence at this stage - a separate verification step will do that.
```

A smaller project with no second step at all can use the same coverage prompt.